**We're building a model picker grouped by family for an app on the Claude API. What goes under each heading for Managed Agents async tools?**

Fourteen models across five families support async tools, the Claude Managed Agents beta feature that lets an agent keep working while its tool calls run:

| Family | Versions | Count |
| --- | --- | --- |
| Claude Fable | 5.2, 5.1, 5 | 3 |
| Claude Mythos | 5.2, 5.1, 5 | 3 |
| Claude Opus | 5.6, 5.5, 5, 4.8 | 4 |
| Claude Sonnet | 5.6, 5.5, 5 | 3 |
| Claude Haiku | 5.5 | 1 |

The same 14 are listed for Claude Models on Google Cloud (Anthropic managed), so the picker works unchanged there. For Claude Platform on AWS, remove the Mythos group, which leaves 11 models.